A hobbyist is writing a Windows app for her chess club, where a coach shows game analysis from his desktop. Displaying it works, and now she wants to clean up properly when the coach finishes.

The Windows guide in the Zoom plugin for Claude shows how to unsubscribe with the Zoom Video SDK Canvas API, the approach in which the SDK renders a share to the app's window. Its example runs this code on `ZoomVideoSDKShareStatus_Stop`:

```cpp
auto it = activeShares_.find(pShareAction);
if (it == activeShares_.end()) {
    return;  // Not subscribed
}

IZoomVideoSDKCanvas* shareCanvas = pShareAction->getShareCanvas();
if (shareCanvas) {
    shareCanvas->unSubscribeWithView(shareWindow_);
}

activeShares_.erase(it);
```

`activeShares_` is the map of active shares, and `shareWindow_` is the app's `HWND`. The code returns if the share action isn't in the map, because the app isn't subscribed to it. Otherwise it calls `unSubscribeWithView` when the canvas isn't null, and it erases the entry either way.